Only when a reader clicks "explain this figure" does a science-journal website start its chart agent, and clicks can be an hour apart. The developer's per-chart cost runs above Anthropic's Chartography benchmark figures, and prompt caching is one place to look.

Those figures assume routine use of a Claude Managed Agents agent. Each chart's first request reads the agent's shared system prompt and tools from the cache, which happens when another session of the same agent ran in the previous 5 minutes. A chart run on its own costs about $0.03 USD more with Claude Opus 5 or Claude Opus 5.5, and about $0.12 USD more with Claude Fable 5.1. For sparse traffic, the estimate should add that amount per chart. The figures also exclude sandbox time, which added under 1% to the August 2026 runs.